A developer on a finance operations team wants to know which inputs and outputs are involved when a proposed grouping rule is previewed, so that he can read the results correctly.

The tres-rollup-review skill in the TRES Finance plugin for Claude Code previews a rollup rule with TRES Finance's `subTransactionRollupRulePreview` GraphQL query:

```graphql
query RollupPreview($rule: RollupRuleInputType!, $startDate: Date, $endDate: Date, $interval: Interval) {
  subTransactionRollupRulePreview(rule: $rule, startDate: $startDate, endDate: $endDate, interval: $interval) {
    subTransactionCount
    transactionCount
  }
}
```

The query takes four arguments: `rule` of type `RollupRuleInputType!`, `startDate` and `endDate` of type `Date`, and `interval` of type `Interval`. It returns two numbers. `subTransactionCount` is the number of sub-transactions the rule would roll up, and `transactionCount` is the number of distinct parent transactions those sub-transactions belong to.